Without leaving the app, a regulatory writer can mark up a Module 2 summary from a regulatory submission using tracked changes, then convert the gap analysis into a slide. Anthropic's Claude Science product guide gives this case to illustrate drafting, redlining (marking up edits) and review done in place, work it associates with medical writing, regulatory and clinical operations staff. The surface it rates best for that work is Claude for Microsoft 365.